**How one iteration of the Claude SDK tool runner works**

The tool runner is a beta helper in Anthropic's SDKs that drives the agentic loop for the Claude Messages API: it executes the tools Claude calls and sends the results back. You iterate over it, and the code inside your loop, called the loop body, runs once for each response.

Every iteration has four steps in a fixed order. First, the runner sends a request to the Messages API built from its current state. Second, it yields the response message to the loop body. Third, the loop body runs, and it may read the message and alter the runner's state before another API call goes out. Fourth, once the body returns, the runner checks whether its message history was modified.

That check decides what happens next. With an untouched history and a message that contains tool calls, the runner appends the assistant message and the tool results, then starts another iteration. With an untouched history and no tool calls, the loop exits. With a modified history, the automatic append is skipped and your state is used exactly as you left it.

The untouched path is the default, in which the runner keeps the conversation state for you after each tool-call turn. Modifying the runner's messages inside the loop body is called taking over message history. Developers do it for three reasons: to retry a turn by discarding the response and resending, to inject a follow-up message, or to construct the tool result themselves.

Taking over has a consequence for that iteration. Neither the assistant message nor the tool results from the turn are appended by the runner, so the validity of the conversation is now your job. If the turn should count, your code must add both pieces.